A plant manager wants a root cause investigation started today on a batch of housings, but the defect write-up says only that they look wrong, and the investigation step will not go forward. In Anthropic's claude-for-manufacturing plugin this is by design. Its NCR contract, which governs the nonconformance report (the formal record that something did not meet its requirement), states: "An NCR without a cited requirement is not an NCR." The report must name the specific dimension, spec, standard clause or customer requirement that was violated. The contract enforces this structurally: the `root-cause-capa` skill blocks when the cited requirement is missing and points back to `ncr-writeup`, the skill that emits the report. The manager's way forward is to return to `ncr-writeup` and identify which requirement the housings violate.